The `services.json` file is one of three data files for the `ops` tool category in the freeform breakout of Anthropic's Agent SDK workshop. It is a JSON array in which each service has a `name`, a `status`, a `dependencies` array, a `current_alerts` array and a `last_deploy` value. The `status` field takes one of three values: `healthy`, `degraded` or `down`.

```json
[{"name": "...", "status": "healthy|degraded|down", "dependencies": ["..."], "current_alerts": ["..."], "last_deploy": "..."}]
```